**`tar` errored while I was preparing the new self-hosted Claude Managed Agents release on Docker Compose. I've already tweaked the new `.env`. Will a retry keep my changes?**

It won't. The commands that prepare the new release overwrite the new `.env` and `compose.config.yaml` every time they run. Save your edits to those two files before you try again, and do the retry in the same terminal.

For a `tar` failure, fix the cause and rerun all the preparation commands. The rule differs when `keep-names.sh` or `cp` is the command that failed: then you rerun only those two, from the old Compose directory.